**Remove Workspace From Service Account (Claude API)**

"Remove Workspace From Service Account" is an organization endpoint of the Claude API that uses the DELETE method. Its path holds two identifiers, the service account's and the workspace's:

```
DELETE /v1/organizations/service_accounts/{service_account_id}/workspaces/{workspace_id}
```

It needs an OAuth access token carrying the `org:admin` scope. Admin API keys are not among the credentials that this endpoint accepts.